**Mailchimp's role in outreach-composer**

In outreach-composer, a skill in Anthropic's small-business plugin, Mailchimp is "a drafting destination, not a send route." When Mailchimp is connected, Claude can save an approved outreach sequence there as campaign content for the owner to schedule. Nothing the skill places in Mailchimp goes out on its own. The owner is the one who presses send, and they do it inside Mailchimp.